Pay runs, employees, salary components, payslips and reimbursements are the items that an AI assistant can work on through one payroll connector on Claude's marketplace. Its listing says the connector "can create, run, track, and manage" them. That description belongs to the Zoho Payroll MCP connector, which can be added to Claude from its marketplace page.